`sweep.mjs` is the sweep of the contracts engine in the anthropics/healthcare plugin. It has no agent loop and performs one toolless extraction per document. The contracts `verify` skill says to check it with `--limit 2`, running against a scratch database chosen through the `CLAUDE_HEALTHCARE_DATA` environment variable. The skill adds a second check: pass `--groups` with a JSON describing one two-document family, then expect workers named in this form in `shard_coverage`:

```
family:<label>
```